The AI-native SDLC playbook, a Claude Academy course on the software development lifecycle (SDLC), addresses one specific problem. Many engineering teams still have the same approval gates, reviews, handoffs, and policies in place, and those unchanged processes stall the productivity gains made by using agentic coding solutions like Claude Code. The playbook responds by bringing Claude into each stage of the lifecycle.